Build Revenue Projections, step 2 of the Discounted Cash Flow (DCF) process in the valuation reference of Anthropic's initiating-coverage skill, covers 5-10 years. A top-down approach goes from market size (TAM) to market share to revenue, a bottom-up approach multiplies units sold by price per unit, and a hybrid combines multiple drivers. The key considerations listed are management guidance and historical growth, industry growth rates and market trends, competitive dynamics and market share evolution, product pipeline and new market opportunities, and macroeconomic factors.